A genealogy site writes family histories with `claude-opus-5-5`, and its developer wants to log the research plan that a second model proposes before each chapter.

The Claude API advisor tool (beta) supplies the second model: the executor (the request's `model`) consults an advisor (the tool's `model`). Logging readable advice is not possible with this executor. `claude-opus-5-6`, `claude-opus-5-5`, `claude-opus-5`, `claude-sonnet-5-6`, `claude-sonnet-5-5` and every Fable or Mythos executor accept only advisors whose output is encrypted. Their advice always arrives as `advisor_redacted_result`, which can be replayed but not read.

Readable advice needs a plaintext advisor such as `claude-opus-4-8`, which only these executors accept: `claude-haiku-4-5`, `claude-sonnet-4-6`, `claude-sonnet-5`, `claude-haiku-5-5`, `claude-opus-4-6`, `claude-opus-4-7` and `claude-opus-4-8`. This pairing, sent with the header `anthropic-beta: advisor-tool-2026-03-01`, returns text that can be logged:

```json
{
  "model": "claude-opus-4-7",
  "tools": [
    {"type": "advisor_20260301", "name": "advisor", "model": "claude-opus-4-8"}
  ]
}
```